**The `platform_agent_session_*` activity types**

`platform_agent_session_created`, `platform_agent_session_updated`, `platform_agent_session_archived` and `platform_agent_session_deleted` are activity types in Anthropic's Compliance API feed that track agent sessions on the API platform. Three more types concern resources attached to a session: `platform_agent_session_resource_added` means one was attached, `platform_agent_session_resource_updated` means one was updated, and `platform_agent_session_resource_deleted` means one was removed. `platform_agent_session_thread_archived` means that a thread within a session was archived. The feed is read with `GET /v1/compliance/activities`.